**Session overrides and retired models**

A session override in Claude Managed Agents (beta) sets the model when a session is created, in place of the agent's own. An override with a supported model replaces the agent's retired model for that session. An override that names a retired model returns a 400 error, and so does a request that sets a retired model on an agent.